# Troubleshooting: A Teammate Cannot Find Your Claude Plugin

**Symptom.** You built a Claude plugin, a group of files that teaches Claude a specific job, and selected Save plugin. Its skills work for you, including in Claude Code, but a colleague sees no sign of the plugin.

**Most likely cause.** A plugin that you add in Claude on the web or in Claude Desktop is saved to your own account. That is why it followed you to Claude Code. Teammates do not receive it automatically, so it stays with you until you take a step to share it.

**Fix.** Use one of the four sharing methods:

1. Give your colleague the plugin as a `.plugin` file.
2. Host the plugin on GitHub.
3. Have an admin provision it across your organization.
4. Select Share, if you are on a Team or Enterprise plan.

**Check the plan.** Plugins are available on all paid plans, namely Pro, Max, Ultra, Team, and Enterprise. Confirm that your colleague is on one of them. Having plugin access does not imply having the Share option, which belongs to Team and Enterprise.

**If the missing plugin is a company one.** Plugins that an organization distributes do not follow the personal-account pattern. Their usual home is a private marketplace that the organization's admin manages, so the admin is the person to ask when a company plugin is not where a teammate expects it.